**Q: The example SQL in the data-context-extractor skill's domain template is just simple SELECT statements, right?**

Not only those. The Sample Queries section of the domain template in Anthropic's Data Analyst plugin has three slots, each labelled by purpose. The first is a basic SELECT/FROM/WHERE/GROUP BY/ORDER BY query that applies the domain's standard filters. The second is for another common query. The third, marked "More Complex Pattern", is built on a CTE, a named subquery introduced with `WITH ... AS`:

```sql
WITH [cte_name] AS (
    [CTE_LOGIC]
)
SELECT
    [final_columns]
FROM [cte_name]
[joins_and_filters]
```